**Finding which questions a summary-indexed RAG pipeline got wrong**

Averages hide individual failures, so seeing how one question fared requires a row-by-row record. Anthropic's Claude Cookbook guide on retrieval augmented generation (July 2, 2024) keeps one for its Level 2 pipeline, which embeds each chunk's heading, text and summary together. The columns are `question`, `retrieval_precision`, `retrieval_recall`, `retrieval_mrr` (Mean Reciprocal Rank) and `e2e_correct`, which records whether the final answer was judged correct. In Python, the pandas DataFrame `df` holding those columns is saved like this:

```python
df.to_csv("evaluation/csvs/evaluation_results_detailed_level_two.csv", index=False)
```

The resulting file, `evaluation_results_detailed_level_two.csv`, sits in the `evaluation/csvs` folder.